**Q: From inside a FastMCP tool, how do I get the server's name or read an MCP resource?**

Use the `Context` object that FastMCP injects when the tool's signature includes `ctx: Context`. Anthropic's mcp-builder Python guide (anthropics/skills repository) lists a capability for each need.

For server configuration, it gives `ctx.fastmcp.name`, which holds the server name. The guide's `advanced_search` example reads it as a plain attribute:

```python
# Access server configuration
server_name = ctx.fastmcp.name
```

For resources, it gives `ctx.read_resource(uri)`, which takes a URI and reads an MCP resource. Resources are data that a server exposes through URI templates such as `"file://documents/{name}"`. `Context` is imported with `from mcp.server.fastmcp import FastMCP, Context`.